**Stopping Claude and approving new apps**

Someone who hands their screen to Claude can halt it whenever they choose. Before Claude moves into an application it has not yet accessed, it asks for permission, and Anthropic states that it always does so. Both protections apply to computer use, the capability in Claude Cowork and Claude Code that has Claude point, click and navigate on the user's computer.